**Signed in is not the same as permitted**

Tom protects his C# analytics server and tests it with a token that was never granted permission to use tools. The call goes through anyway. He had ended his endpoint mapping with a bare `RequireAuthorization()`.

Without an argument, that call admits any valid token. A Model Context Protocol (MCP) server built with the C# SDK on ASP.NET Core needs a named policy to enforce a scope, which is a permission name carried in the token's `scope` claim. This policy splits the claim on spaces and looks for `mcp:tools`:

```csharp
builder.Services.AddAuthorizationBuilder()
    .AddPolicy("mcp:tools", policy => policy
        .RequireAuthenticatedUser()
        .RequireAssertion(context => context.User.FindAll("scope")
            .SelectMany(claim => claim.Value.Split(' '))
            .Contains("mcp:tools")));

// after builder.Build()
app.UseAuthentication();
app.UseAuthorization();

app.MapMcp(mcpPath).RequireAuthorization("mcp:tools");
```

Here `mcpPath` is the endpoint's path, `/mcp` for a server at `http://localhost:3000/mcp`. Tom passes the policy name when mapping the endpoint, after both middleware calls.